**Writing my first self-hosted Managed Agents worker in TypeScript. What code do I need so that Ctrl-C or a stop signal ends it cleanly?**

You have to write that wiring yourself, because `EnvironmentWorker`, the SDK class that executes tools for self-hosted Claude Managed Agents sessions, installs no signal handlers. Turn both SIGTERM and SIGINT into cancellation. In TypeScript, abort the `signal` that you gave the worker, where `controller` is your abort controller:

```typescript
process.once("SIGTERM", () => controller.abort());
process.once("SIGINT", () => controller.abort());
await new EnvironmentWorker({ client, workdir: "/workspace", signal: controller.signal }).handleItem();
```

The other SDKs use their own mechanism. In Go, cancel the context, for example with `signal.NotifyContext(ctx, os.Interrupt, syscall.SIGTERM)`. In Python, cancel the task that is running `run()` or `handle_item()`. A cancelled worker still uploads changed memory files and removes its store directories.